A train-timetable assistant sends a long fixed guide plus the current time with each request. The developer marked the final block for reuse, yet every call pays to save the prompt again and nothing is ever read back.

In prompt caching on the Claude Messages API, a write happens only at the block carrying `cache_control`, called the breakpoint. Marking a block that changes every request, such as a timestamp or the user's input, is safe, but it creates a fresh entry each time and never hits. One breakpoint on the last block that stays identical is usually enough. In Python, with `guide` and `now` as the app's own strings, the `system` argument becomes:

```python
system=[
    {"type": "text", "text": guide, "cache_control": {"type": "ephemeral"}},
    {"type": "text", "text": now},
],
```

Later requests then read that same entry.